**Decision guide: choosing a hosting option for Claude in Microsoft Foundry**

Microsoft Foundry customers have two hosting options for Claude: hosted on Azure and hosted on Anthropic. The questions below follow the guidance Anthropic gave in its changelog when the Azure-hosted option launched.

**1. Is the model you want on Azure?**
The first models offered on Azure were Claude Opus 4.8 and Claude Haiku 4.5, both reached through the Messages API. For a Claude model that is not on Azure yet, Anthropic says to choose hosted on Anthropic.

**2. Are core capabilities enough?**
On Azure, those two models came with core capabilities such as prompt caching and extended thinking. A project that needs the full set of API features should use hosted on Anthropic, the option that was previously the Foundry preview.

**3. Does the processing location matter to your team?**
Hosting on Azure lets you select where inference, the model's work of turning a request into a response, is processed. A US data zone is among the selections, for teams that have data residency requirements.

**4. Do you know who runs the model?**
When Claude is hosted on Azure, Anthropic operates the inference and Anthropic is the data processor.

As an example, a developer who wants Claude Haiku 4.5 with prompt caching finds both in the starting Azure offering. A colleague whose application depends on the complete API feature set picks hosted on Anthropic.